Contributors to a university's Claude-based student help desk submit their instruction packages with a single demo question that always works. The reviewer has no idea how a package behaves on anything else, and she wants a minimum standard for submissions.

For Agent Skills, which are directories built around a `SKILL.md` file, enterprises should require authors to submit an evaluation suite of 3–5 representative queries for each Skill. The suite has to cover three kinds of cases: those where the Skill should trigger, those where it should not, and ambiguous edge cases.

A course-registration Skill might come with these queries:

- Should trigger: "How do I add a chemistry lab?"
- Should not trigger: "When does the gym close?"
- Ambiguous: "Can I change my schedule?"

The single demo question covers only the first kind, so that submission would go back to its author.